**A prompt followed by a blank assistant turn**

In a Cowork session on a user's machine, a user prompt may be followed by an assistant message with nothing in `content`. One cause is that the request was canceled, or the connection closed, by the client before Claude's response completed, so the response went uncaptured. Even words the client had already received by streaming are absent. The Compliance API (Claude Enterprise only) keeps the turn in the local session transcript, typed `content_unavailable`, and names the cause with an assistant-only `provenance.reason`: `client_aborted`.